**Q: Can I assume that every item from `client.messages.batches.results()` has a Claude message in it? I was planning to read them all without checks.**

No. A Message Batch result can be `"succeeded"`, `"errored"`, `"canceled"` or `"expired"`, so test `result.result.type` first. Anthropic's Python pattern reads `result.result.message` only for succeeded results, then takes the first content block whose type is `"text"`:

```python
results = {}
for result in client.messages.batches.results(batch.id):
    if result.result.type == "succeeded":
        msg = result.result.message
        results[result.custom_id] = next((b.text for b in msg.content if b.type == "text"), "")
```

The `""` passed to `next()` is a fallback that gets stored when a message has no text block. Results of the other three types never enter this dict.